Model and effort limits on Haiku 5.5, Sonnet 5.5, and Opus 5.5 in the unified Claude experience are overridden when a Claude Enterprise organization enables automatic model routing. The same step makes routing the default, covering the entire organization or only the custom roles an admin chooses. Both effects come from turning on Auto, the model router Anthropic released in beta on December 14, 2026.